**XML verdicts from an LLM judge can fail to parse**

Asking a judge model to return its verdict in XML does not guarantee that every response will parse. The Claude Cookbook's retrieval augmented generation guide of July 2, 2024 showed this in its recorded end-to-end evaluation, judged by Claude 3.5 Sonnet. Around question 70 of 100, parsing failed on a single verdict, yet the run was not halted and later questions were still graded. The failure showed up in the log as:

```
ERROR:root:XML parsing error: mismatched tag: line 3, column 601
```